Every question typed into a museum's visitor-guide app goes to the Claude API together with the same long catalog of exhibits. To save money, the developer has begun deleting entries from the catalog, and visitors now get blank answers about the missing pieces.

Prompt caching cuts the spend on that repeated context without touching quality. Anthropic calls such levers free wins, and its cost and intelligence guide ranks prompt caching as the largest of them. In Anthropic's measurements it was usually the largest lever overall, and the advice to turn it on holds for any workload and any model.

The documentation at platform.claude.com/docs/en/build-with-claude/prompt-caching covers setup, cache lifetimes and diagnostics. Because visitors pause between questions, the developer counts the gaps between requests before picking a cache duration. The price of a cache read differs by model, so the saving is calculated for the model in use.